**Asked:** If I edit the workspace on one of my `ant` CLI profiles, can my current sign-in reach both the old workspace and the new one?

**Answered:** No, it keeps reaching only the old one. A token from `ant auth login` is scoped to one Claude Console workspace at most. Changing `workspace_id` with `ant profile set` records the new target in the profile config and does nothing else. Credentials issued before the edit are not rebound, so they stay tied to the workspace they were minted for. That lasts until you run `ant auth login` again under the same profile, which mints a token for the new workspace. To use two workspaces side by side, sign in to each under its own named profile.